The computer toolset (`computer_toolset_20260801`) on the Claude API expresses coordinates in the pixel space of the full screenshots your application returns. Calling the `zoom` member tool does not change this: positions given afterward still refer to the full screenshot. Image size is also your responsibility, since each screenshot must already fit within the model's image limits when you send it.